An operator of a containerized invoice-sorting service changes the tracing settings in the container's environment variables and redeploys. The Java service behaves exactly as before. Looking at the code, the developer sees that the Claude client is assembled with a builder that never asks for the environment.

That omission explains the symptom. A client in the Anthropic Java SDK reads its OpenTelemetry tracing environment variables only when it is built with `fromEnv()`. A client constructed without that call does not pick them up. Either of these forms includes it:

```java
var client = AnthropicOkHttpClient.fromEnv();
```

```java
var client = AnthropicOkHttpClient.builder()
    .fromEnv()
    .build();
```

The first form suits a client with no further configuration. The builder form leaves room for additional calls such as `.openTelemetry(...)` before `.build()`. After the developer adds `fromEnv()`, the client reads the variables that the operator sets.